**Where's the status on an exception from the Claude TypeScript SDK? Do I have to parse it out of the message?**

No parsing is involved, because it's a typed field named `status`. All of the exception classes in `@anthropic-ai/sdk` extend `Anthropic.APIError`, which has that field, so it is present whether you caught an `Anthropic.BadRequestError`, an `Anthropic.RateLimitError` or another subclass. One check against the base class inside your `catch (error)` block gives you a generic handler:

```typescript
if (error instanceof Anthropic.APIError) {
  console.error(`API error ${error.status}:`, error.message);
}
```

When the same block also handles particular classes in their own way, test those first and leave this branch for last, since the base class matches every one of them.